Getting a stalled tool call moving again on self-hosted Claude Managed Agents (Docker Compose, development only) does not require a new session when the cause is that all 10 workers are busy. The `ant` chat occupies its terminal, so step out of it with Ctrl+C first; the session stays alive. Next, archive each unused session with `ant beta:sessions archive --session-id <session-id>` so that a worker becomes available. The pending call completes when a worker picks your session up, and you return to the conversation with this command:

```bash
ant beta:sessions connect "$SESSION_ID"
```